**Briefing: The Jotform App Builder Connector and Its Tools**

**What it is.** Jotform App Builder appears in the Claude marketplace at claude.com/marketplace/plugins/jotform-apps. It is a connector for using AI to build and manage no-code apps from within Claude, and its page carries an "Add to Claude" link.

**Tools provided.** The connector comes with nine tools, listed in this order:

1. `send_feedback`
2. `create_app`
3. `edit_app`
4. `search`
5. `list_submissions`
6. `fetch`
7. `download_app_mobile_export`
8. `get_teams`
9. `mcp_app_request`

**Kinds of task.** The listing arranges what the connector is used for under four headings. One is creating apps with natural language, and another is customizing apps that already exist. The third covers the management of users, data and workflows. The fourth is configuring apps and publishing them.

**Claimed capabilities.** By the listing's account, a person working in the chat can adjust an app's layout, put forms and widgets into it, and control its users and their permissions. Payments and workflows can be configured there too, and the finished app can be published and shared. The listing says that none of these steps requires coding, and that none requires leaving the chat.